**Since upgrading self-hosted Claude Managed Agents to 0.20.0, sessions for an agent with several large MCP servers end unexpectedly. What could connect the two?**

One likely link is the size of the tool definitions. Version 0.20.0 allowed each model request to carry up to 256 KiB more of MCP tool input schemas, the descriptions of the arguments that each tool accepts. That extra content takes up room in the context window, and a request that overflows the context window ends the session.

The larger requests can also cost more, even when they fit. The remedy for both problems is the same: go through the agent's MCP tools and enable only the ones it needs for its work.